A performance profiler's Claude agent reports that a function is called inside a hot loop, and an engineer spends an afternoon discovering it is not. The team wants claims tested before people read them.

Anthropic's orchestration mode example for the Claude API (Python SDK, `claude-opus-5-6`) assigns each result a verifier subagent. Its prompt includes the original subtask and the result, and opens "Adversarially verify the subagent result below: try to REFUTE it." The verifier is told to re-derive the claims with bash, look for contradicting evidence, and "Default to refuted if uncertain."

It reports through the `report_findings` tool with the summary `refuted: <why>` or `confirmed: <why>`, citing the file:line or command output that settled the matter. Bash in this example runs model-written commands on the local machine with no sandbox, so add sandboxing before going beyond local experimentation.